**I'm on call and all our Azure service logged is `authentication_error` from Anthropic's token exchange. Where's the actual reason recorded?**

Open the authentication history page in the Claude Console: `https://platform.claude.com/keys/workload-identity?tab=history`. It shows the deny reason for the failed exchange.

Your logs are sparse because the response is opaque. When Anthropic refuses to exchange a Microsoft Entra token for a Claude API access token at `POST /v1/oauth/token`, it returns a `401` `authentication_error` with the message `Authentication failed`, which does not name the failed check. After reading the deny reason, decode the Entra-issued token and compare it with your federation issuer and rule: the issuer URL, the token lifetime, the audience and the claim names.